During a code review, Sofia notices that a teammate's Claude platform tooling has two lists of access levels, one shorter than the other. She suspects a copy-and-paste slip and is about to ask him to merge them.

The two lists are intentional, because the beta Workspaces API on the Claude platform defines two role types. `BetaWorkspaceRole` has five values. `BetaNoBillingWorkspaceRole` has four:

```
"workspace_admin"
"workspace_developer"
"workspace_restricted_developer"
"workspace_user"
```

The only difference is `"workspace_billing"`, which belongs to `BetaWorkspaceRole` and is absent from `BetaNoBillingWorkspaceRole`, as the name suggests. Every other value is shared. Merging the lists would let `"workspace_billing"` into a type that doesn't contain it, so Sofia checks that the shorter list holds exactly these four strings and approves the change with both types intact.